**Checking the database bill and the available options**

Gareth handles finance and operations for a twelve-person software firm. Ahead of a budget meeting he wants to see what the company was billed for on PlanetScale, item by item. The technical lead has also asked him which locations and machine sizes are on offer. He asks whether Claude's link to PlanetScale extends beyond the data itself.

It does. The PlanetScale connector for Claude includes four tools for regions, cluster sizes and billing:

```
planetscale_list_regions_for_organization
planetscale_list_cluster_size_skus
planetscale_list_invoices
planetscale_get_invoice_line_items
```

For the budget meeting, `planetscale_list_invoices` lists invoices and `planetscale_get_invoice_line_items` retrieves an invoice's line items. For the technical lead's question, `planetscale_list_regions_for_organization` lists regions for an organization and `planetscale_list_cluster_size_skus` lists cluster size SKUs. Gareth adds the connector with "Add to Claude" at claude.com/marketplace/plugins/planetscale-connector.